A Windows administrator automates log cleanup with Claude Code, and nearly all of his deletions use PowerShell's `Remove-Item` or the removal commands built into `cmd`. He read the list of targets that make an `rm` dangerous and started applying it line by line to his PowerShell scripts.

That list belongs to a different check. Claude Code's critical-path check covers `rm` and `rmdir` commands whose target is a protected directory, such as a drive root, the home directory or the working directory. `Remove-Item` and the `cmd` removal built-ins have their own checks in Claude Code, separate from that one.

He shouldn't assume that a pattern flagged for `rm`, such as a glob under a shell variable, is treated identically for `Remove-Item`. The rules to consult for his scripts are the ones Claude Code documents under Remove-Item in PowerShell.